**Q: I'm writing error handling for `GET /v1/organizations/spend_limits/effective`. There's only one error code listed for it, so if I catch `organization_type_not_supported` I've covered every failure, right?**

No. `organization_type_not_supported` (HTTP 400) is the only code that belongs specifically to List Effective Spend Limits, but it is not the only failure that you can see. Any method of the Claude API can also return the general HTTP errors, and this endpoint is no exception.

Plan for two cases: a branch that checks `error.details.error_code` in the response body for `organization_type_not_supported`, and a fallback for the general HTTP errors. The endpoint itself is available to Claude Enterprise organizations only, not to Claude Console organizations.